**How Claude for Manufacturing decides an M3 work order is closed**

To decide whether a work order from the Infor M3 ERP is closed, a Claude for Manufacturing skill checks a status name. The shared file `shared/erp-connectors.md` treats `OrderReady` as closed, just as it does `OrderCompleted`, so a skill counts a work order with either value among the closed ones. Both values are read from the work order's `WorkOrderStatus` field.